An internal runbook at a smart-thermostat maker has a section on listing workspaces, reviewing API keys and reading rate limits through the Admin API. It was written for the engineering team's account. The company has since added claude.ai seats for its sales staff, and a developer is asked to extend the same section to them.

It doesn't extend. The endpoints for workspaces, API keys and rate limits are available to Claude Console (Claude Platform) organizations, such as engineering's, and are not available to Claude Enterprise (claude.ai) organizations. The same holds for the Admin API's other Console endpoints, apart from the shared ones.

The shared set is short: members, invites, the IP allowlist (in beta), and usage and cost reports through the Usage and Cost Analytics API. Those topics can appear in both halves of the runbook, with a note that each organization type authenticates with a different Admin API key.